**`limited` and `unrestricted` on a vault credential**

`limited` is the recommended value of `networking` (C# and Go: `Networking`) on an environment variable credential in a Claude Managed Agents (beta) vault. List the exact hosts the key is for. Responses reach the sandbox unredacted, so leave out wildcards, shared-hosting domains and hosts that echo request headers. With `unrestricted`, the real secret is swapped into requests to any host the environment lets the sandbox reach. Listing a host on the credential does not open it, because the environment must allow that host too.